**Why Claude Code did not follow its channel to an older release**

A release channel can move back to a Claude Code release earlier than 2.1.353 without the installed copy following it. Version 2.1.353, released on December 18, 2026, set that behavior to begin on January 6, 2027. A user who does want the earlier release can get it with `claude install <version>`. The rule was stated for native installs.